Claude Approvals comment commands, such as `@claude approvals rerun`, `@claude approve` and `@claude approvals resolve <ids>`, let you act on the **Claude Approvals** check from a GitHub pull request's conversation. Each command has to be posted as a new comment, and the person posting it needs write access to the repository. If a 😕 reaction shows up on the comment, the command wasn't carried out in full.